A logistics firm wants to connect an AWS account to the Anthropic organization behind its new route-summary tool. While gathering details, the developer notices that a sister team already uses that same account through Claude Platform on AWS, under a different Anthropic organization of the company.

This is a reason to pause before linking in the Verification Portal. The Anthropic account team should be contacted first when any of these describes the account:

- It already has zero data retention (ZDR) or a data retention exemption.
- Another of your Anthropic organizations uses it, such as the one behind Claude Models on Google Cloud (Anthropic managed) or Claude Platform on AWS.
- It is an AWS GovCloud (US) account or the standard account associated with one.

The second case fits, so he writes to the account team before clicking Link account. A finished link isn't something he could undo himself.